A revenue chart in an annual report holds information that the surrounding paragraphs may not spell out, and Claude can be asked about the chart itself. Tables, pictures, and text are open to questions too, whether the goal is legal extraction, translation help, or structured output. Vision capabilities make this possible, so whatever limits other vision tasks applies here as well. On Claude Platform, the feature is named PDF support.